**Q: I'm setting up the commercial-legal plugin from Anthropic's claude-for-legal repo for our sales team. I assumed they'd run nda-review directly as its own command whenever an NDA comes in. Is that how it works?**

No. The nda-review skill is not something a user invokes directly. Its frontmatter contains this line:

```yaml
user-invocable: false
```

The way in is the `/commercial-legal:review` command, which loads nda-review when it detects that the document is a non-disclosure agreement (NDA). A salesperson therefore runs `/commercial-legal:review`, and once an NDA is detected, the skill supplies the instructions Claude follows to sort the agreement into GREEN, YELLOW or RED.